**Questions and answers on data, control and payment in Tessera AI**

**What does Tessera AI automate when data is moved?**
Tessera AI, an enterprise transformation platform powered by Claude, automates data mapping, cleansing and validation. Its Claude Marketplace listing puts this under the heading "Move data without surprises" and says governance and audit trails are built in.

**Can a company make the agents follow its own methods?**
Yes. Under what Tessera calls "Bring your own playbook", every agent is guided by the customer's templates and best practices.

**Is the instance shared?**
Tessera says the agents work in an instance isolated to the customer's company.

**Can Anthropic bill the Claude usage?**
It can, through linked billing, which is in beta. The condition is that Anthropic already bills the customer's Claude Platform organization directly. Such a customer can link the organization in Tessera AI, and from then on the bill for Claude usage in Tessera AI comes from Anthropic.

**Which payment options does linked billing allow?**
There are two: an existing Anthropic commitment, or pay as you go.

**Do credits apply?**
Not all of them do. Some credits can't be used.

**Does linked billing cover Tessera's own fees?**
No. If Tessera AI charges a subscription, that subscription is billed separately from the Claude usage.